`client.messages.batches.retrieve(batch.id)` returns the current state of a Claude Message Batch in the Anthropic Python SDK, which makes it the core of a polling loop. A `while True` loop calls it, leaves when `processing_status` equals `"ended"`, and otherwise pauses before the next check, for example for ten seconds.

```python
import time

while True:
    batch = client.messages.batches.retrieve(batch.id)
    if batch.processing_status == "ended":
        break
    time.sleep(10)
```